**We keep project chats in Manual mode, so nothing moves between threads without a human saying yes. Correct? We run Claude Desktop on third-party (3P).**

Not on recent versions. When a thread ends or a thread reminder comes due, the app starts an automatic turn in the project chat. In Claude Desktop 20.12914.0 or later, Claude starts new threads in that turn without asking in **Manual** and **Accept edits** mode, unless you set `autoModeEnabled` to `false`. In those two modes it also steers existing threads without asking.

From Claude Desktop 20.24353.0, Claude steers existing threads without asking even if `autoModeEnabled` is `false`, from the project chat or from another thread. What one thread reports can therefore set another to work with nobody asked. Each thread still asks for approvals as its own mode says.